Hana writes support articles for a hardware company. She types "Convert report.pdf to markdown" when she needs a document reformatted, and wonders whether the team's developer should bother building anything more elaborate.

Her one-line request to Claude works fine. A detailed prompt will probably do much better, though, and a Model Context Protocol (MCP) server is a good place to keep one. MCP servers can define prompts, which are pre-written instruction templates offered to clients. A thoroughly tested server prompt can cover edge cases and give specific formatting instructions that a quick sentence leaves out. It might cast Claude as a document conversion specialist and ask for headers, bullet points and tables as necessary. The developer writes and tests that prompt once, and Hana uses it in place of her short request. The improvement is likely, not guaranteed.